A game studio's tools engineer wrote background guidance on asset naming for an agent built with the Claude Agent SDK. After marking it as something people shouldn't trigger by hand, he printed the startup information, found it missing, and assumed he had broken it.

Nothing is broken. His guidance is a skill, a `SKILL.md` file, and he set `user-invocable: false` in its frontmatter. A skill with that setting still loads, and Claude can still use it. The `system/init` message, the system message with subtype `init` that arrives near the start of the stream, simply leaves it out of two places: the `skills` array, which lists user-invocable skills only, and the `slash_commands` list of commands you can send as `/<name>`. For such a skill, absence from both lists is expected.